An account executive has a first call with a prospect on Thursday and three open questions. What technology does this company already run? How does it spend its money? What sort of business is it?

Those questions line up with what the Claude marketplace listing for Phoenix by HG Insights says users can query. The plugin offers detailed data on what technologies companies use, on their spending patterns, and on their firmographic profiles, meaning descriptions of each company as a business. The tool list contains names that correspond to these subjects: `company_technographic`, `company_spend`, `company_cloud_spend` and `company_firmographic`. To get started, she would use the "Add to Claude" link on the plugin's page at claude.com, which opens in a new tab.